A bus manufacturer's parts-lookup assistant lives in one organization, and a sister team's warranty bot lives in another. Both are tied to the same profile at portal.anthropic.com. The parts developer wants to know whom to notify before the safeguards terms are accepted.

Accepting the terms for Enterprise Frontier Safeguards (EFS, in beta) on Claude Models on Google Cloud (Anthropic managed) turns on the Compliance API, which starts recording activity. It does so in her organization and in any other eligible organization linked to that Verification Portal profile, so the warranty team should hear about it. An organization linked after acceptance can get it too. The parent relationship works differently: the Compliance API doesn't spread from a Claude Console organization to its parent organization or to the parent's other organizations. In a Claude Console organization with EFS, she can't turn it off herself.